Caching in the Claude apps reduces how much reused content counts against your plan's usage limits, and its benefit grows with repetition: the more you use the same content, the more you gain. Content in projects is cached, so each further reference to a project document that is still cached counts less than new content would. A cache does not last indefinitely. It expires after a period of inactivity, and the first message after a long break counts the content in full again.